**Surely job applicants would rather talk to a person than Fountain's AI Recruiter?**

Fountain's own reports say otherwise. Will Jensen, Senior Director of Strategic Projects at the frontline workforce management platform, said in Anthropic's case study: "Our reports show that frontline applicants and workers prefer our AI tooling as well, with the majority of applicants opting to speak with our AI Recruiter instead of a human." AI Recruiter is one of Fountain's Claude-powered capabilities. The case study adds that the AI interface works at any hour with no time constraints, so applicants can finish screening at their own convenience.